**Can I track spend from the event stream, and do I add the usage events together?**

Watch for `session.usage`, and don't sum the events. In the Claude Managed Agents beta, each one is a snapshot of the session's cumulative usage and tracked list cost. The figures are totals so far, so adding successive snapshots would count the same usage more than once; the latest one is the number to display.

Along with the usage totals, the event carries the session's budget when the session has one. A budget's amount is expressed in cents, so "500" means $5. For a session with no budget, expect the usage totals without one.